# Code review: a team checklist for files skipped by Claude Code `/rewind`

A teammate submitted this snippet for engineers on macOS and Linux to run after a Claude Code `/rewind` code restore warns `Restored the code, but skipped N files`:

```bash
# after a rewind warning, look for links
find . -type l
```

**Comment 1: hard links are missing.** `find . -type l` reports symlinks only. Add the second check so hard-linked files show up as well:

```bash
find . -type l              # symlinks
find . -type f -links +1    # hard-linked files
```

**Comment 2: identify the skipped paths first.** The warning may not list every path. In that case, turn on debug logging with `/debug` before restoring again, then read the debug log at `~/.claude/debug/<session-id>.txt` to find each one. The order matters, so the checklist should put `/debug` ahead of the repeat restore. The warning also points to running with `--debug` for the paths.

**Comment 3: an empty `find` result doesn't settle the question.** A path being or becoming a link or other non-regular file is one reason for a skip, and sitting behind a link in a folder that sandboxed commands can write is another. Claude Code also skips a tracked path when its directory changed since the checkpoint, when it is on another computer and the session was resumed, when its backup could not be safely read, or when a file could not be backed up. In that last case, files created since may be kept too. Please list these causes under the commands.

Requesting changes for all three comments.